Naming the action and its target makes a go-ahead unambiguous. "Yes, run the migration on the staging database" tells the model what was approved and where to do it, which a thumbs-up, a "go" or a bare "continue" leaves unsaid. For Claude Fable 5.2, this is the recommended form of approval: each time you ask the model to carry on with its work, say exactly what you want.